`/ship`, the Claude Code command that opens a pull request and helps get it ready to merge, supports four code hosts: GitHub, GitLab, Bitbucket, and Azure DevOps. You can set it up against a public host or against your company's own server. GitLab uses different wording from the others, so what `/ship` treats as a pull request is called a merge request there.